**Code review briefing: Zoom Video SDK storage and ingestion calls**

**Reference to check against.** The partner-built Zoom plugin in anthropics/knowledge-work-plugins keeps `video-sdk-api.md` in its `rest-api` skill. The file describes itself as the authoritative endpoint inventory for the Video SDK and says it mirrors Zoom API Hub's official OpenAPI document, `https://developers.zoom.us/api-hub/video-sdk/methods/endpoints.json`. Methods and paths in it are generated from the `paths` object of that document.

**What needs a second lookup.** Scopes are not settled by the inventory. It notes that each operation defines its own scope names, often granular ones, and directs developers to the API Hub operation page for the exact scopes before implementation.

**A shared pattern.** Storage locations and stream ingestions have the same shape: a collection path that takes GET (list) and POST (add or create), and an item path that takes GET, PATCH and DELETE.

| Resource | Collection | Item |
|---|---|---|
| Storage location | `/videosdk/settings/storage/location` | `/videosdk/settings/storage/location/{storageLocationId}` |
| Stream ingestion | `/videosdk/stream_ingestions` | `/videosdk/stream_ingestions/{streamId}` |

**One extra call for each.** Storage locations belong to Bring Your Own Storage (BYOS), whose settings are updated on the shorter path with `PATCH /videosdk/settings/storage`. For ingestions, `GET /videosdk/sessions/{sessionId}/stream_ingestions` lists those of a single session.

**Points to verify.** Updates to a location or an ingestion should use PATCH on the item path, and creation should use POST on the collection path.